**I'd like Claude to see errors in my code and navigate it properly for the language I work in. Should I build something for that in Claude Code?**

What you're describing is an LSP server, also called a language server. In a Claude Code plugin, it gives Claude diagnostics and code navigation for one language. Before writing anything, check whether an official code intelligence plugin covers your language. If one does, install it and skip building your own.

When no official plugin fits, declare the server yourself in a file named `.lsp.json` at the root of your plugin. This one sets up the Go language server:

```json
{
  "gopls": {
    "command": "gopls",
    "args": ["serve"],
    "extensionToLanguage": {
      ".go": "go"
    }
  }
}
```